One exhibitor has withdrawn from a fair, and the coordinator who manages the floor needs that single company and its stand removed from the ADITUS Evo platform. He wonders whether the assistant his team uses has tools aimed at one record.

The ADITUS Evo MCP connector, which links AI assistants with that platform and can be added to Claude from the Claude marketplace, lists tools that delete a single record by its ID. They include:

```
delete_events_by_id
delete_exhibitors_by_id
delete_booths_by_id
delete_articles_by_id
delete_article_groups_by_id
delete_selections_by_id
delete_access_classifications_by_id
delete_access_timeslots_by_id
```

Each name states the kind of record, followed by `_by_id`. For the coordinator's case, `delete_exhibitors_by_id` matches the company and `delete_booths_by_id` matches the stand. Events, articles, article groups, selections, access classifications and access timeslots each have their own by-ID deletion tool as well.